`customer_type` is a dimension on every Claude Code Analytics API record, and it holds one of two strings: `api` or `subscription`. Neither value changes the scope of the data. A record marked `api` and a record marked `subscription` both describe usage authenticated against your Claude Console organization. In a response it appears as a top-level field of the record:

```json
"customer_type": "api"
```